**Question: Our plan is to push raw Managed Agents webhook requests onto a queue and have a worker verify them later. The backlog sometimes reaches 20 minutes. Any problem, given the signatures stay valid?**

Yes, that design will drop genuine events. `client.beta.webhooks.unwrap()`, the beta SDK method that verifies Managed Agents webhooks, tests age as well as the signature, and it rejects a payload that is more than roughly 5 minutes old. A request that waited 20 minutes fails even with the correct secret and untouched bytes.

Move verification into the HTTP handler. Call `unwrap()` with the raw body and headers as the request arrives, then enqueue what you need from the verified event, such as `event.id`, `event.data.type` and the resource ID. The limit is approximate, so avoid building a delay that sits close to five minutes.